**Q: The model ID I want has no constant in my copy of the Claude for Foundation Models Swift package. Do I have to wait for a release?**

No. Model identifiers in this beta package (OS 27 betas) are `ClaudeModel` values, and you can get one in two ways. The usual way is a compiled-in constant:

```swift
ClaudeLanguageModel(name: .opus5_5, auth: auth)
```

For an ID that isn't compiled in, build the `ClaudeModel` yourself and spell out its capabilities, meaning what the model accepts:

```swift
let model = ClaudeModel(
  id: "claude-experimental-x",
  capabilities: .init(samplingParams: false, effortLevels: [.low, .high])
)
ClaudeLanguageModel(name: model, auth: auth)
```

Declare them accurately. The package uses capabilities to decide which request fields to send, and a field the model rejects produces a hard error.